**Do background commands in Claude Code time out? The same long process survives in my terminal session but gets cut off when I use `-p`.**

The difference comes from the kind of session. In a local session that you work in from a terminal, the desktop app, or the VS Code extension, background commands have no time limit. A session that runs unattended is treated differently, and a `-p` run or a cloud session counts as unattended: there, Claude Code stops a background command when it reaches its time limit.

No time limit doesn't mean a local task can never be stopped. Claude Code still terminates a background task whose output exceeds 5GB, and it cleans up background tasks when it exits.